**`metadata.pluginRoot`**

`metadata.pluginRoot` in a Claude Code `marketplace.json` names the directory under which bare names resolve. A bare name is a single directory name with no `/`. With `"pluginRoot": "./plugins"`, this entry resolves to `./plugins/formatter`:

```json
{ "name": "formatter", "source": "formatter" }
```

The field must itself be a relative path inside the marketplace. It has no effect on a source that already starts with `./`. A source containing `/`, such as `team-a/formatter`, isn't a bare name and still needs the `./` prefix.